**Q: I figured the response would repeat my bearer token so I could double-check it was saved, but it's missing. Did the create call drop it?**

The missing token is expected behavior. In the Claude API's Managed Agents beta, sensitive credential fields are never returned in responses, so the `token` you send when creating a `static_bearer` vault credential (`POST /v1/vaults/{vault_id}/credentials`) is not echoed back. The response's `auth` object holds just two things, the MCP server URL and the credential type:

```json
{
  "mcp_server_url": "https://example-server.modelcontextprotocol.io/sse",
  "type": "static_bearer"
}
```

A successful call is signalled by HTTP 200 and a credential object whose `id` starts with `vcrd_`. Your code shouldn't try to read the token out of that object.